Priya runs operations for a small furniture importer, and most of what her team agrees on gets said out loud in meetings. She already keeps that meeting history in Spinach AI, and she also works in Claude during the day. Her question is whether the two can be linked so that Claude can draw on what was discussed.

A plugin for this exists. Spinach AI is listed in the Claude marketplace on claude.com, and its purpose is to connect Claude to a user's Spinach AI meeting history. The listing describes Spinach AI as "the system of action for conversation data," which is the listing's own wording for the product. To set it up, Priya opens the listing at https://claude.com/marketplace/plugins/spinach-ai and selects "Add to Claude," a link that opens in a new tab.